**Proving that a POST came from the server**

A backend developer named Idris is building an MCP server that notifies customers' agents about repository pushes. He planned to invent his own token header so that receivers could trust his requests. The Model Context Protocol Events Extension (SEP-3415, created 2026-10-05, status Final) already settles this: webhook deliveries follow the Standard Webhooks signature scheme. Every POST to the callback URL carries `webhook-id`, `webhook-timestamp` and `webhook-signature`.

To sign, Idris joins the `webhook-id` value, a period, the `webhook-timestamp` value, another period and the request body. He computes HMAC-SHA256 over that with the subscription's secret, which the client supplied, encodes the result in base64 and prefixes it with `v1,`.

```
webhook-id: msg_2KWPBgLlAfxdpx2AI54pPJ85f4W
webhook-timestamp: 1739980800
webhook-signature: v1,<base64 HMAC-SHA256(secret, "msg_2KWPBgLlAfxdpx2AI54pPJ85f4W.1739980800." + body)>
```

A retry keeps the `webhook-id` but gets a new timestamp, so his server computes the signature again for each attempt.